Finding the channels shared across an entire Slack Enterprise Grid can require a different filter value in the beta Claude Tag API for Claude Enterprise. Claude Tag can store such a channel against the Grid instead of against one of its workspaces. Send List Slack Channels a `slack_workspace_id` (Java `slackWorkspaceId`, PHP `slackWorkspaceID`, C# and Go `SlackWorkspaceID`) that identifies the Grid. Channels stored this way report the same value as their `slack.workspace_id`. That value begins with `E` and is the Grid's Slack org ID.